**Wrapped commands, `find` actions and macOS removal targets**

Placing a denied command behind an exec wrapper such as `sudo`, `env`, `setsid`, `ionice` or `watch` does not get it past a Claude Code Bash deny rule. An allow rule written as `Bash(find:*)` stops short of auto-approving `find` with `-exec` or `-delete`. Under a `Bash(rm:*)` allow rule on macOS, the paths `/private/{etc,var,tmp,home}` are handled as dangerous removal targets. Anthropic shipped these security changes together in Claude Code 2.1.113.